**Admin approval comes first for Slack MCP integration**

A Slack workspace administrator must approve MCP integration before anyone in that workspace can use the Slack MCP server through the plugin. Access to such an approved workspace is one of two things to have ready before setup, and the other is an installed copy of the Claude Code CLI or Cursor IDE. Both requirements apply to the Slack plugin listed under `partner-built/slack` in Anthropic's knowledge-work-plugins repository.